Claude's voice mode offered many more languages on every plan as of Anthropic's July 23, 2026 update. The languages available included English, French, German, Hindi, Indonesian, Italian, Japanese, Korean, Portuguese (Brazilian), Spanish (Latin America) and Spanish (Spain). Users could switch language mid-conversation, either by telling Claude out loud or through the language picker in voice settings, since the language is not detected automatically.